**When can I let clients send traffic again after upgrading self-hosted Claude Managed Agents? And what if things look broken?**

Run one test first, on Kubernetes or Docker Compose alike: start a session and ask the agent to run a command. A command that runs is your signal that clients can resume sending messages. After that, complete whatever had to wait for the upgrade, such as replacing exposed secrets.

Two outcomes count as failure: the new release doesn't start, or the command doesn't run. Troubleshoot the upgrade in either case. Roll back if you can't fix the cause, and know the cost beforehand. The database migration can't be undone, so a rollback might mean restoring a backup and losing everything written since.